**I put `tools` at the bottom of my request body, so a small change there only costs a little cache, right?**

*Claude API, prompt caching enabled. I'd like to trim the list midway through a chat.*

It costs the whole cache. Editing the `tools` array changes the very front of the prompt prefix (the leading content that prompt caching reuses), so the entire prompt cache is invalidated. That is why `tools` normally stays fixed for a conversation's lifetime.

Editing a tool's entry in `tools[]` also invalidates earlier thinking blocks. Sending them back returns a 400 on every account on Claude Opus 5.6, Claude Sonnet 5.6, Claude Fable 5.2 and Claude Mythos 5.2, and possibly on other models that run the check.

To trim tools while keeping the cache, look at mid-conversation tool changes (beta).